A support-tools developer wants a live console line for every tool that an agent uses, and has been pasting print statements into each tool by hand. His managed-agents sessions are served from a self-hosted environment.

The Anthropic TypeScript SDK lets him watch from one place with the beta `client.beta.sessions.events.toolRunner(...)`, a `SessionToolRunner`. It is the sessions-side counterpart to `client.beta.messages.toolRunner`. For each call the session is waiting on, it runs the matching tool, posts the result and yields a `DispatchedToolCall`.

```ts
const sessionClient = client.withOptions({ authToken: environmentKey });

for await (const call of sessionClient.beta.sessions.events.toolRunner(work.data.id, {
  tools: [myCustomTool],
})) {
  console.log(`${call.name} -> ${call.isError ? 'error' : 'ok'}`);
}
```

Here `work` is a claimed work item, `work.data.id` is its session ID, and the environment key authenticates the per-session calls. This runner sends no heartbeats for the work item. The self-hosted worker, `client.beta.environments.work.worker({ ... })`, is the piece that sends them.